An administrator at a design agency, Lena, keeps a hand-typed table of the credentials that her developers use to call the Claude API. She suspects that it is incomplete and would rather have a TypeScript script read them from the platform, inspect one and edit it.

The Anthropic TypeScript SDK manages organization API keys in beta under `client.beta.organization.apiKeys`. `list({ ...params })` calls GET /v1/organizations/api_keys and returns a `BetaAPIKeysPage`. `retrieve(apiKeyID)` calls GET /v1/organizations/api_keys/{api_key_id}, and its only argument is the key's ID. `update(apiKeyID, { ...params })` sends a POST to that same path and adds a parameters object. Both `retrieve` and `update` return a `BetaAPIKey`.

```ts
// client: the SDK client; listParams, changes: request parameters
const keys = await client.beta.organization.apiKeys.list({ ...listParams });
const key = await client.beta.organization.apiKeys.retrieve(apiKeyID);
const updated = await client.beta.organization.apiKeys.update(apiKeyID, { ...changes });
```